**My YOLO model works, but I want better results. Is there anything in the Ultralytics YOLO plugin for improving it methodically instead of guessing at settings?**

Look at yolo-tuning, one of the skills in the Ultralytics YOLO plugin in the Claude marketplace. It is intended for improving or comparing Ultralytics YOLO models in Ultralytics Platform or in code, and for running hyperparameter search or autotraining. The listing says it covers Platform experiment comparison and what it calls "the systematic improvement playbook". The plugin keeps this separate from its yolo-training skill, which is described as being for training, fine-tuning and validating models.